Sofia's company reaches Claude through Claude Platform on AWS. A runbook she inherited detaches a workspace from a trace backend using `api.anthropic.com` and a bearer API key, but her team works with AWS credentials, so she needs the equivalent for her setup.

The beta Remove a Telemetry Destination Workspace endpoint, which takes one workspace off a telemetry destination's list, is called on Claude Platform on AWS through a regional host with a SigV4-signed request:

```bash
curl https://aws-external-anthropic.$AWS_REGION.api.aws/v1/organizations/telemetry_destinations/$DESTINATION_ID/workspaces/$WORKSPACE_ID \
    -X DELETE \
    -H 'anthropic-version: 2026-10-21' \
    --aws-sigv4 "aws:amz:$AWS_REGION:aws-external-anthropic" \
    --user "$AWS_ACCESS_KEY_ID:$AWS_SECRET_ACCESS_KEY" \
    -H "x-amz-security-token: $AWS_SESSION_TOKEN" \
    -H "anthropic-workspace-id: $ANTHROPIC_AWS_WORKSPACE_ID"
```

The workspace being removed is `WORKSPACE_ID` in the path, while the `anthropic-workspace-id` header takes its own variable, `ANTHROPIC_AWS_WORKSPACE_ID`. Removal stops the workspace's spans under an `include` list and starts them under `exclude`.